Error logs for a furniture-assembly helper show occasional 404s. They tend to appear when someone spends a while bolting a frame together before asking about the next step.

The helper uses message threads, the Claude Messages API beta that holds a conversation on the server briefly. When the API can no longer continue a thread, the continue request returns a 404 error with the code `thread_not_found`. The fix is a replay: a new create request carrying the full conversation, the new messages included, along with `system` and any `tools`. In this Python sketch, `history` is the app's saved transcript and `new_messages` is the unanswered turn:

```python
replayed = client.beta.messages.create(
    model="claude-opus-5-6",
    max_tokens=1024,
    system="You guide customers through furniture assembly.",
    messages=history + new_messages,
    thread={"type": "create"},
    betas=["message-threads-2026-08-12"],
)
```

The following turn continues with `replayed.id` as `previous_message_id`.